The Claude API's Create a Memory endpoint can be called with curl at `https://api.anthropic.com`. The request below creates a memory at the path `/P` in the store named by `$MEMORY_STORE_ID`. It sends the beta header `anthropic-beta: agent-memory-2026-07-22`, the version header `anthropic-version: 2026-10-21`, and the API key as a bearer token.

```bash
curl https://api.anthropic.com/v1/memory_stores/$MEMORY_STORE_ID/memories \
    -H 'Content-Type: application/json' \
    -H 'anthropic-version: 2026-10-21' \
    -H 'anthropic-beta: agent-memory-2026-07-22' \
    -H "Authorization: Bearer $ANTHROPIC_API_KEY" \
    -d '{
          "content": "content",
          "path": "/P"
        }'
```